# Cost optimization on the Claude API as a constrained problem

Reducing Claude API spend has a constraint and an objective. The constraint is the pass rate that the product needs, set from baseline runs of an eval, which is a fixed set of tasks with known correct outcomes. The objective is cost, minimized under that constraint. A team without an eval cannot tell savings from regressions.

The unit of cost is the completed task rather than the token. A model with a lower per-token price can still cost more end to end when it needs extra turns or retries, so usage is rolled up per task and read beside pass rate.

Levers are applied in order of their risk to quality:

1. **Prompt caching** changes only the price of tokens that were already being sent, so it goes first and stays on.
2. **Input, loop and output management** change what the model sees or keeps. They cost quality only when overshot.
3. **Effort and model selection** change what the model can do, so they come last.

The third group has its own sequence. When thinking and tool calls dominate spend and the eval shows headroom, lower the effort setting (`output_config.effort`) first, then drop a model tier and sweep effort again. Each step is a direct capability trade and is taken one notch at a time against the eval.

The Claude Cookbook cost-optimization guide (August 2026) applied this method to a claim adjudicator with a 100% pass-rate bar. It started from unoptimized Opus at high effort and ended at Sonnet with medium effort and an explicit cache breakpoint, at a 13x lower cost. For a production decision, the guide advises around fifty eval cases and no fewer than five trials per configuration to minimize nondeterministic variance.